**"Self-hosted sandboxes" and "self-hosted Managed Agents" sound like the same product to me. Is there a trick for telling them apart?**

Read each name literally, because it states what you host. With self-hosted sandboxes, you run the sandboxes, the isolated workspaces where an agent's tools execute, while Anthropic keeps the service and the model. With self-hosted Managed Agents, you run the sandboxes and also the service (the API, agent loop, and storage), and the model runs at Anthropic or at a provider that you choose.

The third Claude Managed Agents option is the default, cloud sandboxes. There, Anthropic hosts the sandboxes, the service, and the model.